**Matching a question to a function in AI Search Visibility by Markifact**

A person who wants to know how a brand fares in AI search may be asking one of several different questions. AI Search Visibility by Markifact, a Claude marketplace plugin whose listing opens with "Measure and improve AI search visibility in Claude," assigns those questions to different functions of a component named Markifact's AI Search Visibility MCP. The matches below follow Markifact's own claims in that listing.

**What do AI products say about the brand?** This calls for the answer check. Markifact says that the MCP examines how Google AI Mode, Claude, Perplexity, Gemini and ChatGPT answer about the user's brand. These five are the products that the listing names for the check.

**What is happening with AI citations and AI crawlers?** This calls for the tracking function. In Markifact's description, both AI citations and AI crawlers are tracked with Microsoft Clarity.

**How many clicks come from AI Overviews and AI Mode?** This calls for the click report. According to the listing, the MCP draws AI Overviews clicks and AI Mode clicks from Search Console.

The two outside tools serve separate purposes in this arrangement. Microsoft Clarity is paired with citations and crawlers, while Search Console is paired with clicks. Someone interested in AI Mode specifically has two functions to consult in the plugin: the check of how Google AI Mode answers about the brand, and the report of AI Mode clicks from Search Console.